**Can simply sending a message kill open scripts? It seems to happen on subagents more than on the main thread.**

Yes, and the asymmetry is real in Claude Managed Agents with async tools (beta). On the primary thread, your next message ends scripts at just one stop: an `exhausted` error (a `session.error` whose `retry_status` type is `exhausted`) from outside a model request. New calls can run until then. On a subagent's thread, the next message ends scripts after any stop except the budget.

Three conditions hold on both kinds of thread:

- The message must arrive before the thread goes idle.
- A script that waits only on you remains open.
- The rule doesn't cover an error that comes as a thread starts to run again.